**I came across Cloudinary Asset Management in the Claude marketplace and I'm honestly not sure what it's for. I assumed it only handles pictures. Am I right?**

No, its scope is wider than pictures. The Claude marketplace listing describes the Cloudinary Asset Management MCP Server as "A comprehensive MCP server for managing your Cloudinary assets." It goes on to say: "Upload, organize, search, and transform images, videos, and files with AI-powered tools." In the listing's own description, then, three kinds of content are covered (images, videos and files) and four activities are named (uploading, organizing, searching and transforming). The tool names match this, since `list-images`, `list-videos` and `list-files` each appear in the server's tool list.